# Questions about hook approvals in Claude Code

A `PreToolUse` hook is a command that Claude Code runs before a tool executes, and it can return `"allow"` or `"deny"` for the call. These answers cover hooks defined in a settings file or a plugin's `hooks/hooks.json`.

**My hook returns `"allow"`. Why am I still prompted?**
Some prompts can't be suppressed by a hook. They are the prompts for reading from a network path, for an MCP tool marked `requiresUserInteraction`, for a connector tool your organization set to `ask` (in sessions where that setting reaches Claude Code), and for a tool that an Agent SDK app marks `always_ask`, unless the permission mode approves that call.

**Why does my approval do nothing for file edits in plan mode?**
In plan mode the edit is treated as though no hook existed: it gets the prompt, block, or approval it would otherwise get. Approve the plan, or move to another permission mode, to lift this limit on hook approvals.

**Can anything approve a call that my hook blocked?**
A mod can, in one setup: the machine has neither managed settings nor a `managed-mcp.json` file, and the session isn't using `/login` credentials for a Team or Enterprise plan.

**My Team plan login is stored. Does that count?**
It doesn't when the session runs on an API key or a long-lived `CLAUDE_CODE_OAUTH_TOKEN`. Such a session isn't using the stored login.

**Can a mod approve a blocked edit in plan mode?**
No. There it can approve a blocked call only when the call is read-only.